The IT department at a logistics-software maker took six weeks to process a DNS ticket. The TXT record is finally in place for the company's shipment-status assistant, yet pressing **Check** in the Claude Console reports that the record has expired.

The assistant is a Linked billing app, a beta Claude Platform OAuth feature under which customers link their organizations and are billed for Claude API requests. The record that proves control of the app's domain has a limited life: it works for 30 days, counted from the moment the Console first displays it, not from when it's added to DNS. Six weeks is past that limit.

The developer clicks **Get a new record**, has the new record added to the domain's DNS, and clicks **Check** again until the domain reads **Proven**. Because a DNS change can take up to 48 hours to take effect, the second ticket should be finished well within 30 days.